**The Zoom plugin's catalog of official Zoom repositories**

Anthropic's knowledge-work-plugins repository on GitHub contains a partner-built Zoom plugin, a Claude plugin for planning, building and debugging Zoom integrations. Among its reference files is `skills/general/references/community-repos.md`, a curated list of repositories that Zoom itself publishes under github.com/zoom. The file sorts them by product or SDK, and its groups include Zoom Apps SDK, RTMS, Team Chat & Chatbots, Cobrowse SDK, and Tooling & Utilities.

Several entries are building blocks for a developer's own code. For Zoom Apps, `zoom/appssdk` is the NPM package of the Zoom Apps SDK. It sits beside three samples: `zoomapps-sample-js` is a Hello World Zoom App in vanilla JavaScript, `zoomapps-advancedsample-react` is an advanced React sample, and `zoomapps-workshop-sample` is a getting-started workshop.

RTMS is Zoom's abbreviation for Real-Time Media Streams. The entry named `zoom-rtms`, which links to github.com/zoom/rtms, is a cross-platform RTMS wrapper covering Node.js, Python and Go. C++ developers have `rtms-sdk-cpp`, the C++ RTMS SDK, also identified as librtmsdk.

The Team Chat group offers `node.js-chatbot`, a chatbot library for Node.js, and `node.js-chatbot-cli`, a chatbot command-line tool. Alongside them are `chatbot-nodejs-quickstart`, a Node.js quickstart, and `chatbot-python-sample`, a Python chatbot with threading.

The last two groups are short. Cobrowse SDK has two official samples, the quickstart `CobrowseSDK-Quickstart` and `cobrowsesdk-auth-endpoint-sample`, which handles JWT generation for Cobrowse. Tooling & Utilities holds a single official tool, `probesdk-web`, for testing the device, network and server connection.